**From raw events to something a user can read**

Front ends for Claude Managed Agents (beta) receive a log of session events, while users expect chat messages and cards that describe tool activity. Handling that whole translation in a single place is an approach you can see in running code. The spreadsheet analyst in `managed-agents/assistant-ui`, part of `anthropics/claude-quickstarts`, passes the log through one reducer and builds its interface from assistant-ui primitives. This app is the assistant-ui quickstart.